The cold-start interview of the ip-legal plugin, in Anthropic's claude-for-legal repository, presents six commands:

- `/ip-legal:clearance`: knock-out search for a proposed trademark, with a confidence call
- `/ip-legal:infringement-triage`: take-down vs. cease-and-desist vs. monitor
- `/ip-legal:fto-triage`: freedom-to-operate analysis
- `/ip-legal:cease-desist`: drafts a takedown or cease-and-desist, with escalation routing
- `/ip-legal:oss-review`: open-source license obligations
- `/ip-legal:portfolio`: trademark and patent renewal status